Claude Enterprise includes several Claude Code surfaces that Claude Console does not offer: Claude Code on the web, Claude Code on mobile, Claude Code in Slack (called Claude Tag), and Code Review. The plan also adds custom data retention controls. For purchasing, Claude Enterprise is available via AWS Marketplace, which lets an organization that already buys through that channel run procurement there.